Farida manages bookings for a wedding venue and uses Claude with a scheduling app she connected months ago. One morning the vendor's newsletter mentions that its server address has moved, and she wonders whether something has gone wrong or been compromised.

What she is seeing is an endpoint change behind a listing in the Claude Connectors Directory, the catalog of MCP servers that serves claude.ai, Claude Desktop, Claude Mobile, Claude Code, and Cowork. The endpoint is the URL at which the provider's MCP server is reached. Providers occasionally update it, for example moving from `https://mcp.example.com/sse` to `https://mcp.example.com/mcp`. Such a move is a routine change made on the provider's side. Farida's existing connection keeps working on its original address, although Claude now labels it as a custom connector.